**Can my prompt hook in Claude Code tell when someone sends a screenshot or a document along with their message?**

Yes, as of Claude Code 2.1.348. That release added a field named `attachments` to the input that `UserPromptSubmit` hooks receive. The field describes the images and documents that were sent with the prompt. Each image comes with a file path, so a hook can find the image file from the hook input. Claude Code's changelog mentions the file path for images specifically; documents are listed in `attachments` as well, but the path is described only for images.